A sociology master's student looks at the literature map Claude drew from his attached papers on gig work and frowns. A paper he considers a link between two schools sits squarely inside one of them, and he is tempted to assume the map must know better.

The clusters in Claude's map, meaning its groupings of papers by claim, are Claude's interpretation. They are one reading of the debate, meant to be checked against the reader's own understanding. Where the map matches his sense of the field, he has confirmed something. Where it differs, either he is wrong and Claude's read is sharper, or his read is sharper than Claude's. The second case is an insight he can write up.

He should tell Claude that he sees the paper as a bridge and watch the map adjust.